A successful server chart upgrade doesn't bring back the dispatcher, the component that manages sandboxes in a Kubernetes deployment of self-hosted Claude Managed Agents. What comes next depends on the cluster. Where GKE is at 1.36.3-gke.1767000 or later and sandboxes are on the `v1alpha1` API, steps specific to the GKE version apply. Any other cluster restarts the dispatcher by upgrading the sandbox chart once per environment, each time with that environment's own Helm release name, namespace and sandbox values file:

```bash
helm upgrade cma kubernetes/chart --namespace cma -f cma-values.yaml --wait
```